A wrong citation, a number with no traceable origin and a figure that disagrees with its underlying code are three errors that Claude Science, Anthropic's beta product for scientific analysis, is built to flag. Ahead of presenting results, it can search for claims that can't be traced back to evidence and point them out. The component that does this job is called the background reviewer.